**Four ways to tighten `match` in an Okta federation rule**

`match` holds the conditions that an Okta token must meet before an Anthropic federation rule lets it be exchanged for Claude API access through Workload Identity Federation. It should be locked to the narrowest scope that fits the use case. Four measures do this:

- Set `subject_prefix` to the service app's exact Client ID.
- Set `audience` to the value configured on the authorization server.
- Match on custom Okta claims.
- Create one rule for each service app.

```json
"match": {
  "subject_prefix": "0oa1b2c3d4e5f6g7h8i9",
  "audience": "https://api.anthropic.com"
}
```